**Reading a multiagent run: threads, cost and files in the Claude Managed Agents session viewer**

A multiagent session in Claude Managed Agents has several threads, and a single list of events is a hard way to follow them. The Console session viewer presents the same session visually with no code. Developers and Admins, and no other roles, reach it through Managed Agents -> Sessions in the Console sidebar. Alongside the session list and transcript, it has two parts that matter most for multiagent work.

The first is the timeline minimap, which gives each thread its own lane.

The second is the Inspector, a side panel shown or hidden with the `d` key. It has five tabs named Session, Events, Tools, Resources and Threads. Threads reports status, context size and cost for each thread, plots context size for the current thread, and lets you switch to another. Session holds details, metadata and a chart of cumulative cost against the budget. A budget's amount is expressed in cents, so "500" is $5. Tools covers every configured tool with its call count, failures and median duration, and can jump to any call.

Resources answers what the session had available and what it left behind. It lists mounted files, repos, memory stores together with per-session memory changes, files in `/mnt/session/outputs`, and skills under `/workspace/skills`.

When one event explains a problem, append `?event={event_id}` to the session URL. The resulting deep link opens that event and belongs in an error report beside the Console link.